A receptionist often has to look up people stored in Filevine, and she asks whether Claude has any way to reach details like phone numbers and email addresses, or only names.

The Filevine API Connector in the Claude marketplace gives Claude access to the Filevine API, and its listing names tools, the individual operations it exposes. Eight of the listed tools concern contacts:

```
get_fv_app_Contacts
get_fv_app_Contacts_2
get_fv_app_Contacts_Countries
get_fv_app_Contacts_PrimaryLanguages
get_fv_app_Contacts_addresses
get_fv_app_Contacts_emailaddresses
get_fv_app_Contacts_phones
get_fv_app_Contacts_projects
```

Going by their names, `get_fv_app_Contacts_phones` and `get_fv_app_Contacts_emailaddresses` match her question, while others refer to addresses, countries, primary languages and projects. What she can retrieve depends on her own account, since the connector respects the permissions and access available to the connected user.